The `modernize-transform` command in Anthropic's Code Modernization plugin looks for the legacy code at `legacy/$system`, where `$system` is the name of the system being modernized. That path is often a symlink to where the code really lives, so Claude is told to state its target in one line before starting, using:

```
readlink legacy/$system
```

If `legacy/$system` does not exist, Claude's instruction is to stop, say so, and offer this fix:

```
/code-modernization:modernize $system --source <path to the code>
```